**Trading a JWT for Claude API access directly**

A workload holding an identity JWT, such as one from AWS STS, can run the Workload Identity Federation exchange itself over HTTP. The request carries `content-type: application/json` and this body:

```json
{
  "grant_type": "urn:ietf:params:oauth:grant-type:jwt-bearer",
  "assertion": "$JWT",
  "federation_rule_id": "fdrl_...",
  "organization_id": "00000000-0000-0000-0000-000000000000",
  "service_account_id": "svac_...",
  "workspace_id": "wrkspc_..."
}
```

Replace `$JWT` with the token. The organization ID is a UUID, while the rule, service account and workspace IDs begin with `fdrl_`, `svac_` and `wrkspc_`. Send the request to the Claude API token endpoint at `https://api.anthropic.com/v1/oauth/token`.